Different problems in a Claude ticket router call for different remedies once standard prompt engineering and guardrails have been applied. With 20 or more intent categories, a single prompt can become unwieldy, which points to a taxonomic hierarchy of classifiers. Requests that vary too much for one prompt's examples point to a vector database with similarity search retrieval. Foreseeable mistakes, such as those on indirect requests, emotional messages or tickets with several issues, point to accounting specifically for expected edge cases.